An app's error handlers can stay quiet and its automatic retries can stay idle while users of a Claude API integration get no answer. This happens when a safety classifier, a check on requests and responses, declines a request: the API still replies with status 200, so nothing keyed to HTTP errors reacts. Such a reply is a refusal, and the app's own code must catch it by looking for `stop_reason` equal to `refusal`.